**Q: My MCP server answers a POST over Streamable HTTP with an SSE stream. Can I slip unrelated requests into that stream before the final response? I remember the spec only saying "should".**

That wording was tightened. SEP-2260, a Model Context Protocol Standards Track proposal created 2026-02-16 with Final status, changed the rule for POST-initiated SSE (Server-Sent Events) streams. Your server MAY still send JSON-RPC requests and notifications ahead of the JSON-RPC response, but those messages now MUST relate to the client request that opened the stream. The 2025-11-25 specification said SHOULD. If a client POSTs `tools/call`, whatever you send on the resulting stream has to concern that call. The SEP records the design as accepted, so check the current MCP specification for later changes.